Padding a prospect list with weak companies in order to hit a target number is the quickest way to strip the ranking of meaning, and the ranking is what the business owner is really being given. That reasoning, from the scoring guide for lead-finder in Anthropic's Small Business plugin, supports a minimum score of 4. Lead-finder omits every company whose lead score falls under that mark.